The deployment tool on Dmitri's MCP (Model Context Protocol) server groups its placement settings in a `target` object, and the region sits inside it. To let the load balancer see the region in an HTTP header, he is about to flatten the tool's arguments and change every existing call.

Flattening is unnecessary. SEP-2243 (created 2026-02-04, status Final) says that `x-mcp-header`, the annotation that mirrors a parameter into an `Mcp-Param-{name}` header on Streamable HTTP, MAY be applied to properties at any nesting depth within `inputSchema`, not only top-level ones:

```json
{
  "type": "object",
  "properties": {
    "target": {
      "type": "object",
      "properties": {
        "region": { "type": "string", "x-mcp-header": "Region" }
      }
    }
  }
}
```

The annotation goes on the nested string, since only integer, string and boolean parameters qualify, and its value must remain case-insensitively unique across the `inputSchema`. Dmitri confirms the rule in the current MCP specification, which supersedes the finalized proposal where they differ.